The project file `.claude/settings.json`, kept in Git, is where team hooks for Claude Code go. A hook is a script that can allow, ask, or block before Claude acts. An engineer can switch off a hook defined there, for example with `disableAllHooks` in their local settings. Non-negotiable hooks belong in managed settings instead, which the platform or IT admin owns and which an engineer's own settings can't switch off. Even a managed gate remains subject to the limits of the gate script itself and to limits in how the settings are delivered.